**Q: I've looked through the `MessageCreateParams` builder for somewhere to put a workspace id, since our Claude key covers more than one workspace. Am I looking in the wrong class?**

Look at the client instead. For an API key that isn't scoped to one workspace, the Anthropic Java SDK setup sends the workspace id as a header named `anthropic-workspace-id`, and you set it while building the client:

```java
AnthropicClient client = AnthropicOkHttpClient.builder()
    .fromEnv()
    .putHeader("anthropic-workspace-id", "wrkspc_...")
    .build();
```

Swap `wrkspc_...` for your real workspace id, which begins with that prefix. Start from `AnthropicOkHttpClient.builder()` so that you have a chain for `.putHeader(...)`. The `.fromEnv()` step inside the chain still resolves your credentials from the environment.